`CLAUDE_CODE_ENABLE_TELEMETRY` is one of the OpenTelemetry variables that Claude Code v2.1.282 or later ignores in the `env` of project and local settings. Also ignored are the enhanced telemetry beta pair `CLAUDE_CODE_ENHANCED_TELEMETRY_BETA` and `ENABLE_ENHANCED_TELEMETRY_BETA`, the content variables `OTEL_LOG_USER_PROMPTS`, `OTEL_LOG_ASSISTANT_RESPONSES`, `OTEL_LOG_TOOL_CONTENT`, and `OTEL_LOG_TOOL_DETAILS`, and `OTEL_RESOURCE_INCLUDE_HOST`, which adds the machine's name and ID. Among these, only an off value such as `0` for `OTEL_LOG_USER_PROMPTS`, `OTEL_LOG_TOOL_CONTENT`, or `OTEL_LOG_TOOL_DETAILS` still applies.